**Q: I built an MCP server and my unit tests all pass. Is that enough testing before I submit it to the Claude connector directory?**

Unit tests alone don't cover what Anthropic asks for. Before you submit an MCP connector, exercise every tool your server exposes in two ways. First, run each tool through the MCP Inspector, described at https://modelcontextprotocol.io/docs/tools/inspector. Second, add the server as a custom connector in Claude and call each tool from there. Both rounds need to cover all of the tools, not a sample. The directory's criteria require every tool to return a successful response when called with valid parameters, and generic errors such as "Internal Server Error" with no detail fail review, so watch for those while you test.